Picture an agent in a self-hosted Claude Managed Agents deployment whose session began after the last backup and which was partway through a turn. Two things can happen to its work. Unless someone copies them, the files in the session's `/workspace` are lost. Turns left unfinished are also run again, so tool calls from those turns may execute a second time. These are the effects of a database restore on work in progress.